Every deploy of Oskar's support-triage service pushes a container image that is heavier than he would like. The service uses the TypeScript Agent SDK, is installed with Yarn 1.x, and runs on x64 Linux with glibc.

Yarn 1.x doesn't apply npm's `libc` field, so the image contains two platform packages for the SDK's bundled Claude Code binary: one for glibc and one for musl. Oskar can reclaim the space by deleting the package that doesn't match the libc where the app runs. For his glibc runtime on x64, the musl package goes:

```bash
rm -rf node_modules/@anthropic-ai/claude-agent-sdk-linux-x64-musl
```

He runs this in the image build after the install step. What matters is the libc of the environment in which the app runs, so a musl runtime would keep the musl package. On a development machine the same deletion is only temporary, because Yarn reinstalls the package at the next dependency change.